`rewindFiles()` changed in two ways in version 0.3.347 of the Claude Agent SDK for TypeScript. It began to leave as they are a file whose backup failed and files created since, and both kinds count in `skippedLinks` and not in a dry run's `filesChanged`. Its result also gained `skippedForFailedBackup`, present on dry runs too, which gives how many files were left alone because a backup had failed.